`allow_mcp_servers` (Java: `allowMcpServers`; PHP: `allowMCPServers`; C#: `AllowMcpServers`; Go: `AllowMCPServers`), when set to `true` in an environment's networking, disables one check in Claude Managed Agents (beta). That check runs at session creation under `limited` networking and compares the hosts of the agent's declared Model Context Protocol (MCP) servers with `allowed_hosts`. After it is turned off, an MCP host missing from the list no longer produces a 400 error when the session is created.